Signing in to the finance cluster requires an analyst to approve a request on her phone. By the time she unlocks it and taps approve, Claude Desktop has already given up on the remote session.

A Claude Desktop SSH connection times out after 30 seconds by default. With the device's OpenSSH client, a route through a jump host or a `ProxyCommand` can get more time. When a route is always slow, or times out while the user types or approves a sign-in, the fix is a `ConnectTimeout` in the host's entry in `~/.ssh/config`. She adds that setting to the cluster's entry, with a value that leaves enough time for the route and for her approval.